**Q: Every term we get a fresh batch of students who need weeks to learn our procedures. Does Anthropic's law school clinic plugin do anything for that, maybe even a handout?**

It does both. `/ramp` in the Claude for Law School Clinics plugin (claude-for-legal repository) is interactive onboarding for semester turnover. It reads the clinic handbook the professor uploaded at setup and teaches it, with low-stakes practice exercises (a fake intake, a practice draft, a research roadmap) before the student touches a real case. For the handout, run:

```
/ramp --card
```

This generates a one-page student reference card covering commands, what Claude can and can't help with, and verification habits, meant for day one. The semester-handoff skill, which produces end-of-semester offboarding memos, is the mirror of `/ramp`.